**Restricting permission modes for terminal developers**

Keeping developers out of Auto mode in terminal Claude Code takes one change in the Enterprise Admin Console: switching off **Allow Auto mode**. Blocking bypass permissions mode is handled separately, through **Disable bypass permissions mode**, which causes Claude Code to refuse that mode. An administrator finds both controls on the **Capabilities** page within **Organization settings > Desktop 3P**.